**Tallying screws in a tray photo**

Asked how many screws lie in a parts tray, Claude Sonnet 5.6 can give a number, but that number is an estimate. Large quantities of small objects are where counts from Claude models are most likely to be off. The photo itself adds risk if it is sideways, of poor quality, or smaller than 200 pixels, since such inputs may cause errors or hallucinated details. These two weaknesses are known as the counting and accuracy limitations of Claude vision.